**Q: I already have Read, Edit and WebFetch permission rules in Claude Code. I thought those had nothing to do with the sandbox. Do I need to copy them over?**

They are connected. Claude Code adds certain permission rules from your settings to the sandbox's own lists:

| Permission rule | Sandbox list |
| :- | :- |
| `Edit` allow | `allowWrite` |
| `Edit` deny | `denyWrite` |
| `Read` deny | `denyRead` |
| `WebFetch(domain:...)` allow and deny | `network` domain lists |

The first three lists belong to `sandbox.filesystem`. One caveat applies on Linux and WSL2: wildcards in `Edit` rules, other than a trailing `/**`, don't work for sandboxed commands. Add those paths directly to `allowWrite` for an allow rule or `denyWrite` for a deny rule.